The create response for a Claude Tag domain entry (a Bundle's host allow or block rule) is the entry itself with defaults filled in. Its `type` is `bundle_domain` and its `id` begins with `apr_`. This is the response for an allow entry that was sent with hosts only, from the beta Claude Tag API for Claude Enterprise organizations:

```json
{
  "type": "bundle_domain",
  "id": "apr_01Tk7mWb4XcQ9dF2yLs8Vn3e",
  "bundle_id": "capp_011CZkZjLP1cWxj5EtMmdgbq",
  "match": {
    "hosts": ["status.example.com"],
    "ports": [443],
    "methods": ["GET", "HEAD", "OPTIONS"],
    "path_patterns": null,
    "condition": null
  },
  "action": { "type": "allow" },
  "read_only": false,
  "created_at": "2026-12-16T10:12:45Z",
  "updated_at": "2026-12-16T10:12:45Z"
}
```